Which lots count as sold depends on the cost basis strategy an organization selects in TRES Finance. Selling the oldest acquisitions before newer ones is first-in, first-out, or `FIFO`. Doing the reverse, with the newest acquisitions going first, is last-in, first-out, or `LIFO`. Taking a weighted average of cost over all lots is `AVG`. An organization that wants first-in, first-out ordering together with support for impairment accounting uses `FIFO_IMPAIRMENT`. These explanations are the ones the tres-cost-basis skill gives Claude to share when a user asks.